Two values are passed when a PHP or Ruby application authenticates to Amazon Bedrock with a bearer token through Anthropic's SDKs: the token, which replaces AWS credentials, and a region like `us-west-2`. Both SDKs put the token in their API key slot. PHP code imports `Anthropic\Bedrock` and calls `withApiKey` on `Bedrock\Client`, and Ruby code constructs `Anthropic::BedrockClient`.

```php
<?php

use Anthropic\Bedrock;

$client = Bedrock\Client::withApiKey('your-bearer-token', 'us-west-2');
```

```ruby
require "anthropic"

client = Anthropic::BedrockClient.new(api_key: "your-bearer-token", aws_region: "us-west-2")
```